"Use connect tokens for this tunnel" and a **Beta token** are two signs that lead to the same Claude Enterprise leak response. Either can appear on a research preview MCP tunnel's page in claude.ai. The response has three cases, and you carry out each one that fits. The first covers a Beta token that could be exposed. The second covers a Tunnels API key, a cluster, a host, or an Owner's account. The third catches any other exposure. The banner or token on the page selects these steps, and the **Beta** badge does not.